Imagine a script that sends a notification and then processes data for twenty minutes. If the sandbox stops during the processing, the whole tool call starts over in a new sandbox and the notification goes out again. The one case without a rerun is a call that your client approved, which returns an error. Keep commands that are harmful when repeated out of long turns, because self-hosted Claude Managed Agents on Kubernetes and Docker Compose enforces a 1-hour limit on every sandbox.